**How rows without a project or tag arise in the Usage and Cost Analytics API**

The Usage and Cost Analytics API on Claude Platform can break an organization's usage and cost down by project and by project tag. This reporting is in beta and uses the beta header `analytics-usage-cost-2026-08-24`. Some rows in such a report carry no project or no tag value, and these rows are expected. They come in two kinds, which a report grouped by both project and project tag keeps apart.

The first kind has no project ID, and a row of this kind has no tag value either. It collects usage outside any project, even when the chat or session itself has a tag. It also collects usage from products that don't record a project, most usage from before reporting by project was available to the organization, and some usage that had no project assigned when it occurred although its session has one.

Two narrower cases land in the same place. Some usage from Claude Code or Cowork on a person's own computer appears there when it is for a project the person can't open, perhaps because the project is deleted, sits outside the organization, or is someone else's private project. Part of the cost of each claude.ai Research run also appears there, while the chat's own messages still count under the chat's project.

The second kind has a project ID but no tag value. Its usage happened in a project that had no value for the tag at that moment, for example an upgraded project whose tags weren't copied. Filtering for usage with no value lists only the rows that have no tag value.